Guests of a ski resort chat with Claude about the morning snow report, which the developer uploads with a six-hour lifetime. Every afternoon the chat starts failing, though nothing was deployed. He had also noted the lifetime setting in the design doc as the way old reports get erased.

Both points concern expiry in the Claude Files API, set with `expires_in_seconds` at upload. Once a file has expired, a Messages API request that references its `file_id` fails, which explains the afternoon errors. Since an expiry cannot be changed after upload, the remedy is a fresh upload with a new ID, or a longer value from the start. The upload's `expires_at` field shows when the cutoff comes.

The design note needs revising too. Expiry is not a guaranteed-deletion control. Before relying on it for data handling, a developer should read "File expiration" in Claude Platform's Files documentation.